**A partner at another company is getting an invite to my doc in Claude Docs. Does she need an account, and can she use Claude on it?**

Yes to both. People you invite need a Claude account and sign in to Claude to open the doc, and people inside your own organization need an account as well. Once she's in, your partner can ask her own Claude to work on the doc, but only within the access you gave her. Claude acts with the permissions of whoever asks, so if you invited her with view access, her Claude can't edit the doc.